**Our team is split between Claude and Cursor. I believe BlueConic MCP isn't tied to Claude alone. True?**

True. The BlueConic listing in the Claude marketplace says that the same codebase behind BlueConic MCP also works with Cursor, VS Code, and other stdio-based MCP clients. BlueConic MCP is the locally run tool that connects an assistant to a BlueConic CDP (customer data platform) over the Model Context Protocol. The condition to note is "stdio-based": beyond the two named editors, the stated compatibility covers MCP clients that communicate over standard input and output. A team using both Claude and Cursor can therefore rely on one BlueConic MCP codebase for both.